# Pre-Release Checklist for an Agent Skill

Run through these checks before adding an Agent Skill to a collection used with Claude on Claude Platform. All of them concern `SKILL.md`, the file that holds the Skill's YAML frontmatter (`name` and `description`) and its Markdown body.

- [ ] **The name follows an accepted pattern.** Gerund names such as `processing-pdfs` are suggested. Two alternatives are also acceptable: noun phrases (`pdf-processing`, `spreadsheet-analysis`) and action-oriented names (`process-pdfs`, `analyze-spreadsheets`).

- [ ] **The name matches its neighbors.** If the other Skills use noun phrases, this one should as well. A consistent pattern lets people tell what a Skill does from its name, cite Skills in conversations and documentation, search and organize many Skills, and maintain a cohesive, professional library.

- [ ] **The description is in third person.** "Processes Excel files and generates reports" passes. "I can help you process Excel files" and "You can use this to process Excel files" do not. The description becomes part of the system prompt, and a mismatched point of view there can cause discovery problems.

- [ ] **The description is not vague.** Reject `Helps with documents`, `Does stuff with files` and `Processes data`. Claude needs enough detail from this field to determine when the Skill should be selected.

- [ ] **The body is shorter than 500 lines.** Staying under that length gives optimal performance. A body that is nearing 500 lines should have some of its content split into separate files.